Two colleagues at a solar-panel monitoring firm compared terminals after following the same walkthrough, and the screens didn't match. One saw the release note ahead of the deploy report. The other saw the reverse, in different sentences. They began hunting for a typo.

Neither copy is necessarily wrong. Both ran the Python program from the Claude Managed Agents (beta) async tools tutorial, where an agent on `claude-opus-5-6` is asked to deploy a branch and then to draft a release note while the custom tool `deploy` runs in a background thread. The program prints the agent's messages as they arrive, and both their wording and their order differ from run to run.

A better thing to compare is the last line, which the client itself prints from the session's stop reason. On a normal run, each colleague should see:

```text
Session idle: end_turn
```